**Protecting Ubuntu security updates on devices with offline Claude Desktop**

A single failed download can cause an Ubuntu device to miss its security updates if the wrong tool handles Claude Desktop updates. Administrators who host the offline package of Claude Desktop on third-party (3P) in their own apt repository should therefore keep that repository out of `unattended-upgrades`, which skips Ubuntu's security updates as well once a download fails.